An in-house user who calls `/employment-legal:matter-workspace` in Anthropic's claude-for-legal employment-legal plugin is meant to get an explanation, not an error, since having workspaces disabled is normal for that user. The skill has Claude say that matter workspaces are off, and point people who really serve several clients to `/employment-legal:cold-start-interview --redo`, where they can pick a private-practice setting. What triggers this response, and keeps the skill from running, is `Enabled` being `✗` in the `## Matter workspaces` section of the practice-level CLAUDE.md.